Kwame, a paralegal, has a long afternoon of document summaries ahead and is about halfway through his Claude allowance. He assumed he'd have to hit the wall first before claiming the free refill on his account, and he dreads being cut off mid-task.

He doesn't need to wait. A Claude limit reset, which Anthropic gives occasionally to eligible plans, can be redeemed before any limit is reached, through Settings > Usage and the "Reset for free" button in the Limit resets section. The catch is that redeeming it is permanent: there is no undo once he confirms. A five-hour or weekly reset brings that limit back to full, so using it at the halfway point restores only the half he has spent. Kwame should weigh that before clicking the second "Reset for free."